Four annotations are identical on both tools of Anthropic's mcp-builder example server for MCP (Model Context Protocol) TypeScript SDK v2: `readOnlyHint: true`, `destructiveHint: false`, `idempotentHint: true` and `openWorldHint: true`. One of the two also sets `outputSchema: UserSchema`, a Zod schema for a user, and builds its request path with `encodeURIComponent(user_id)`. It delivers the parsed record twice, as text and as structured data:

```typescript
return {
  content: [{ type: "text", text: JSON.stringify(user, null, 2) }],
  structuredContent: user
};
```

That tool is `example_get_user`; its companion is `example_search_users`.